**Before I run a delete on an Artifact through Anthropic's Compliance API, let me check: it wipes every version, and there's no getting it back?**

That's right on both counts. The Delete Code Artifact endpoint permanently deletes the Code Artifact along with all of its versions. The operation is destructive and cannot be undone.

```
DELETE /v1/compliance/apps/code/artifacts/{artifact_id}
```

The path identifies the Artifact by `artifact_id` alone, and the whole Artifact goes, not one version of it. A 200 response signals that the deletion has been initiated and the Artifact is claimed, with removal of the content completing asynchronously.